Teams that want to build agents, host them in the cloud and deploy them at scale can do so through a set of composable APIs from Anthropic. Rakuten's General Manager of AI for Business, Yusuke Kaji, said the offering let his company scale safely without building agentic infrastructure itself. Anthropic calls this suite of APIs Claude Managed Agents.